**When an organization counts as not read, and when its first run begins**

An organization goes unread on a run of the Compliance API's daily Security posture check in two cases: its calls keep failing after retries, or the Security posture endpoint does not serve it and returns 404 each time. Pace calls, handle 429s, and never treat a failed call as a change. Your first run for an organization is fixed by its first 200 response. Record that moment from the response's `evaluated_at` field, in a list of the organizations that return a 200.